Trying a new direction on a Claude Design project does not have to cost you the version you already have. Although version history isn't part of Claude Design yet, you can ask in the chat for the work to be kept, with wording such as "Save what we have and try a completely different approach." The current project gets saved, Claude tells you where it is, and that earlier iteration stays available to mention later in the same conversation.